Weeks after a phone call, a kitchen remodeler cannot remember whether he promised a homeowner the tile work as part of the price.

The Activity tab is where he would look in the lightweight CRM, the simple record that the crm-autopilot skill in Anthropic's Small Business plugin has Claude build for owners with no CRM. Each row holds a Date (when the thing happened, not when it was logged), a Type (email, call, meeting or note), the Contact, the Deal, a Summary of three to five lines, and Next step set (yes or no). The tab is append-only: rows are added and history is never edited. The skill's reason is that this tab is the record the owner relies on when they cannot remember what was agreed.